**How does my page talk to Zoom Contact Center Smart Embed? I've integrated plenty of SDKs, but this one seems to be an iframe.**

It is an iframe, and your page hears from it through `message` events. The partner-built Zoom plugin for Claude describes the Smart Embed Runtime in its Contact Center web reference, "Web Lifecycle and Event Model", as four steps:

1. Load the Smart Embed iframe.
2. Listen for `message` events from the iframe.
3. Respond to init, search and control requests.
4. Map engagement and contact data to CRM or app entities.

So listening is only part of the job. The reference names three kinds of request that your code responds to: init, search and control. The final step connects the engagement and contact data to the entities in your own CRM or application.